**What do I actually get back when Claude drafts a grant report for us?**

*Our grant period just ended and I heard Claude can write the report. Is the result something I can send straight to the foundation?*

Not straight away. The /grant-reporting skill in Claude for Nonprofits, a plugin used in Claude Cowork, gives you a draft laid out according to the funder's own report form, and every figure in it comes with a source. Where your documents lacked a figure or an explanation, the draft has a bracketed placeholder. Finishing it is your part: add the missing figures, write the explanations, and then submit the report to the funder yourself.